A cloud developer inherited code that tells each agent run which AWS role to act as. While modernising it, he added the newer field beside the existing top-level `role_arn`, and requests began failing with a 400 error.

In the beta Create Session endpoint for Claude Managed Agents on Amazon Bedrock, `execution_identity` names the IAM role in his account that the session runs as. The top-level `role_arn` is the older name for the same field. New code uses `execution_identity`, and a request holding both fails with a 400 error, so he deletes the old one. The role named here is not the execution role of the sandbox that `environment_id` points to.

```json
{
  "agent": "<agent ID>",
  "environment_id": "<sandbox ARN>",
  "execution_identity": {"type": "aws_role", "role_arn": "<role ARN>"}
}
```